**Positioning text on outflow and inflow arrows**

An outflow label in a TRES transaction diagram is centred at x=191 and an inflow label at x=457, the midpoints of their arrows. Each one sits 12px above its arrow in 10.5px text of weight 500, with `text-anchor` set to "middle". Two prohibitions go with this layout: no two labels may share a y coordinate, and labels near node edges may not use `text-anchor="start"`. Claude is given these rules by tres-tx-story, the skill in the TRES Finance plugin for Claude Code that diagrams a blockchain transaction from its hash.